**Q: One of my teammates says our agents' working files get wiped after a while on self-hosted Claude Managed Agents. What does that, and is it a risk on an older release?**

That's idle cleanup. When a session has sat idle for a set length of time, idle cleanup removes the files in that session's `/workspace` directory. Two situations make it risky. If you run release 0.17.x or earlier, it can remove files that you still need. The same danger exists after any restore of a database backup, regardless of which release you're on. Since rolling back an upgrade can land you in either situation, switch idle cleanup off as part of preparing the rollback.